# Welcome Memo: How Our EKS Services Get Claude API Access

Since you will be fielding access requests, here are the conventions we follow. Our pods use Workload Identity Federation (WIF): Kubernetes projects a signed service-account token into the pod, and the Anthropic SDK exchanges it for Claude API credentials.

**Start in the Console.** At `platform.claude.com/keys/workload-identity`, the Workload identity page, choose **Connect workload** and then the **AWS** tile. The wizard sets up the federation issuer, the Anthropic service account and the federation rule. If you script it with the Admin API, the issuer and rule values do not change.

**Count issuers by cluster.** An issuer registration covers one cluster, so a new cluster gets a new one:

```json
{
  "name": "prod-eks-uswest2",
  "issuer_url": "https://oidc.eks.us-west-2.amazonaws.com/id/6FA42E7BFDE8549CB...",
  "jwks": { "type": "discovery" }
}
```

Copy `issuer_url` so that it is identical to the `iss` claim in that cluster's tokens. Discovery mode works because the EKS JWKS endpoint is public.

**Count rules by environment.** Production, staging and development each get their own federation rule with the tightest `match` block that fits. Decline requests to widen one `subject_prefix` until it spans all three.

**Name the workload exactly.** Write `system:serviceaccount:<namespace>:<name>` with no `*` after `system:serviceaccount:`. A value such as `system:serviceaccount:inference:*` is a prefix match. Approve it only when every service account in the namespace is meant to map to the same Anthropic service account.

**Keep application code short.** Put `ANTHROPIC_IDENTITY_TOKEN_FILE`, `ANTHROPIC_FEDERATION_RULE_ID`, `ANTHROPIC_ORGANIZATION_ID`, `ANTHROPIC_SERVICE_ACCOUNT_ID` and `ANTHROPIC_WORKSPACE_ID` in the Pod spec. The SDK reads them automatically, so a Python service builds its client without arguments:

```python
import anthropic

client = anthropic.Anthropic()
```